**Three starting points in Jason Clinton's CISO guide**

"Zero risk isn't the job: a CISO's guide to agentic AI," by Anthropic Deputy CISO Jason Clinton, gives three places to start. First, run the agentic use case with the most internal pressure through the guide's four risk questions, aiming to find the conditions for approving it rather than to produce a verdict. Second, take the guide's seven requirements to the teams and vendors building agents, and ask the identity provider (IdP), the SIEM and any agent vendor which ones they can show working in your stack today. Third, decide the trust boundary by writing down what counts as untrusted content.